**A title, a long prompt and a PDF: which `ant` input fits each**

Consider three pieces of data bound for the Claude API through the `ant` CLI. A session title is a scalar, and scalars or short structured values belong in flags. An agent definition with a multiline system prompt and a list of tools is nested, so it is best passed as a document on stdin. A PDF already sits on disk, and file contents reach string or binary fields through an `@file` reference.